**Q: I'm on a current scvi-tools release, so a CUDA version mismatch shouldn't be possible anymore, correct?**

That is mistaken. The scvi-tools environment setup reference in the bio-research plugin (anthropics/knowledge-work-plugins on GitHub) gives the affected versions for a CUDA version mismatch as "Any", so a recent release is not exempt. The reference attributes version mismatches to an incompatibility between PyTorch and CUDA, and its solution is to reinstall PyTorch for the CUDA version on your machine. Check that version with `nvidia-smi` or `nvcc --version`, then use the matching install command:

```bash
# CUDA 11.8
pip install torch --index-url https://download.pytorch.org/whl/cu118

# CUDA 12.1
pip install torch --index-url https://download.pytorch.org/whl/cu121
```